**Leaf reconstruction errors in `axt-verify`**

`axt-verify` rebuilds a leaf, the entry that represents an event in the Access Transparency transparency log (beta), from each served event. When reconstruction is impossible, the event fails and the exit status is `1`. Examples include a documented field holding something other than a string, a field name present twice, and a `type` that is absent or is an unrecognized variant of an Access Transparency type. Rows belonging to other activity types are handled differently by `axt-verify events FILE`: it skips them without failing them.